An oral history archivist has long interview transcripts with no headings, where speakers drift from farming to family to the flood of their childhood. He wants each retrievable piece in his Claude API research tool to stay on one subject, and his team can afford extra computation and development time.

Semantic-based chunking is the match. It is the most sophisticated chunking approach for a RAG (Retrieval Augmented Generation) pipeline. The text is first divided into sentences. Natural language processing then determines how related consecutive sentences are, and chunks are built from groups of related sentences. This produces the most relevant chunks.

The costs are real: the method is computationally expensive, requires understanding the meaning of individual sentences, and is more complex to implement than the other strategies. If those costs prove too high, sentence-based chunking is a practical middle ground for most text documents.